`access.json`, the config file of the iMessage channel plugin for Claude Code, has six top-level keys: `dmPolicy`, `allowFrom`, `groups`, `mentionPatterns`, `textChunkLimit` and `chunkMode`. The first four govern which incoming texts reach the assistant, and the last two govern how outgoing text is split. An example with no group chats enabled looks like this:

```jsonc
{
  "dmPolicy": "allowlist",
  "allowFrom": ["+15551234567", "friend@icloud.com"],
  "groups": {},
  "mentionPatterns": ["^claude\\b", "@assistant"],
  "textChunkLimit": 10000,
  "chunkMode": "newline"
}
```